Ines runs marketing for a furniture retailer and wants help from Claude with the tracking setup on her company's website. Before she adds anything, her manager asks who built the tool and whether anyone has confirmed that the builder is who it claims to be.

The tool she found is Google Tag Manager Skills by PaidSync.ai, a plugin in the Claude marketplace. Its maker is PaidSync, and it appears under two categories, Marketing and APIs. The plugin carries the Verified developer tier. That label answers her manager's second question, because Verified plugins come from developers whose identity Anthropic has verified. To install it, Ines uses the "Add to Claude" link on the plugin's marketplace page.